A school administrator is building a small Python tool so that office staff can ask about enrollment in everyday language. She is stuck on how to describe her tables to the model and has started drafting an elaborate nested format.

Plain text is what the Claude Cookbook guide "Text to SQL with Claude" (September 23, 2024) uses in its Claude API prompts for `claude-sonnet-5-5`. Each table gets a line `Table: <table name>`, followed by one indented `- column (TYPE)` line per column, and a blank line separates one table from the next. The guide's SQLite test database comes out like this:

```
Table: departments
  - id (INTEGER)
  - name (TEXT)
  - location (TEXT)

Table: employees
  - id (INTEGER)
  - name (TEXT)
  - age (INTEGER)
  - department_id (INTEGER)
  - salary (REAL)
  - hire_date (DATE)
```

She writes her student and class tables in the same layout and includes that text in the prompt, so Claude knows how to translate a staff question into SQL.